**Passing a result from one hook to a later hook**

One Claude Code hook can hand its analysis to another by saving it in a temporary file, provided the two belong to sequential events (for example PreToolUse followed by PostToolUse). Hooks that run in parallel cannot be linked this way. The saving hook computes a risk level and stores it:

```bash
risk_level=$(calculate_risk "$command")
echo "$risk_level" > /tmp/hook-state-$$
```

The later hook reads that file, uses "unknown" if the read fails, and for a "high" value writes "High risk operation detected" to stderr and exits with code 2. In the plugin-dev toolkit's "Advanced Hook Use Cases" reference, this is called hook chaining via state.